When one running Claude Code session already has a conversation open, a stopped background session holding the same conversation can't be opened. Until v2.1.203, trying it caused the stopped session's row to fail. From that release the attempt was declined and a message was shown. This handling is part of agent view, which is in research preview.